When authentication is handled by one central service and the backend resource servers sit elsewhere, getting those backends to emit WWW-Authenticate headers is hard. The difficulty grows in multi-tenant deployments where hundreds or thousands of MCP instances come and go dynamically, because a header-only requirement forces heavy coordination between components. This deployment problem was the rationale for Model Context Protocol proposal SEP-985 (2025-07-16), which let clients discover protected resource metadata at a well-known URL. SEP-985 is preserved as the accepted design, and the current specification supersedes it on requirements.